An onboarding wizard at a car dealership group checks whether a typed branch ID is real by fetching that branch's Claude settings and treating "not found" as "no such branch". The check gives wrong answers.

Claude Platform's Compliance API makes this 404 uninformative on purpose. `GET /v1/compliance/organizations/{organization_id}/settings` returns the same `not_found_error` body when the ID is not among the organizations that the key covers, when it is not a valid UUID, and when the settings endpoint is not enabled for the parent organization:

```text
organization `91012d09-e48b-438e-a489-1bebfd8fa6f9` not found in this organization's hierarchy
```

The response does not reveal whether an organization exists. The wizard should verify IDs against List organizations instead. If an ID confirmed there still returns 404, the settings endpoint is not enabled for the parent organization, and the developer contacts the Anthropic representative.